**Latency matters to us. Which location should the key ring for our Claude encryption key be in, and do we need a fresh ring?**

Choose `us-east5` or `us-central1` for the lowest latency. Neither is mandatory: a Google Cloud KMS key used for Claude customer-managed encryption keys (CMEK) can live in any Cloud KMS location.

A fresh key ring is optional as well. If you have a ring that suits you, reuse it and skip ring creation. To make a new one, fill in your ring name, project ID and location:

```bash
gcloud kms keyrings create <your-keyring-name> \
  --project=<your-project-id> \
  --location=<region>
```

For example, `<region>` can be `us-east5`.